**Briefing for supervising attorneys: what `/legal-clinic:draft` leaves to people**

*Subject.* The `/legal-clinic:draft` skill, part of the legal-clinic plugin in Anthropic's claude-for-legal repository, generates first drafts of law school clinic documents such as motions, letters, petitions and declarations.

*How drafts are built.* Claude is instructed to use the clinic's practice-area template and to fill what can be filled from the facts. Placeholders remain explicit, and plausible-sounding invention is ruled out. Wherever the draft makes a legal assertion, it is to be marked as a hypothesis that the student verifies.

*Stated limits.* By its own account, the skill does not produce final work product, does not guess at missing facts and does not file documents. Strategy and legal theory are also outside its role: the draft takes the most common approach for the document type, and the student judges whether that approach suits the client. Jurisdiction-specific research is still required, because the skill only applies ingested local rules and flags where rules were missing or might have changed.

*Your role in filing.* The skill regards a filing with a court or agency as a consequential action. The gate is the workflow under `## Supervision style` in `~/.claude/plugins/config/claude-for-legal/legal-clinic/CLAUDE.md`, backed by the Part 0 role check confirming that a licensed supervising attorney owns the clinic setup. No supervision style lets a court filing skip supervision.

*Ethics reference.* The skill's output cites ABA Formal Opinion 512 (2024) for the point that "generative AI use requires competence, supervision, and verification", and adds that the draft is designed to be supervised and verified and "is not designed to be trusted without that."